**Q: I've been in sales for years, and entering call records into our customer system is still the chore I like least. Does any Claude product cover that?**

Yes: logging sales calls to a CRM (customer relationship management system) is something Claude in Chrome can be used for. Claude Academy covers it in a use case named "Log sales calls to your CRM," tagged Sales and listed at 10 minutes. The entry sits on the use cases page at academy.claude.com/use-cases, in the "More ways to use Claude" group with the rest of the Claude in Chrome examples.